# Worked Example: A Non-Compete Question

This example follows the instructions in `cocounsel-legal:deep-research`, the skill that runs Westlaw Deep Research for the CoCounsel Legal plugin.

A user writes, "How have courts treated non-compete agreements for executive employees?" The first step of the skill's workflow is framing the query, which means restating the legal question in clear, natural language. No jurisdiction appears in the message, so the skill has Claude ask which to use. The user answers "California and New York." Two jurisdictions fall within the limit of three.

Claude then initiates research with an MCP tool:

```
legal_research_start_deep_research(query, jurisdictions)
```

Here `query`, the required string, holds the non-compete question. The optional list `jurisdictions`, which allows up to 3 strings, holds `["California", "New York"]`. The response contains a `conversation_id` and an initial `status`.

None of those mechanics should reach the user. The skill's communication rules forbid mentioning tool calls, tool-call budgets, polling, status checks, internal limits, conversation IDs, `percent_complete`, or other implementation details. Claude is to talk about the research itself and say that it is ongoing and that a report will be completed soon. Should Claude need to pause before the research completes, the rules say not to explain why.

Two different answers to the jurisdiction question would have ended the run before it began. A request to compare five states exceeds three jurisdictions, and the skill suggests AI Jurisdictional Surveys on Westlaw for that. A request about Canadian law is non-U.S. law, for which the skill suggests a country-specific version of Westlaw, such as Westlaw Canada or Westlaw UK, or else Westlaw International.